Domain verification, which lets the Compliance API Activity Feed record account-level activities for members on another email domain, has a side effect when the parent organization requires SSO (single sign-on). The newly verified domain then requires SSO as well, for the same products. Everyone with an address on that domain must sign in with SSO, whether or not they are a member, and a person who is not set up in the identity provider cannot sign in.